**Got `thread_not_found` after adding a user message to nudge an unfinished turn along. What now?**

Send the full conversation in a new create request. That's the fix for this case in the Resumable Messages beta on the Claude API (header `resumption-2026-10-08`).

The wider rule for message threads runs as follows. When a turn on a thread is unfinished and you hold no usable resumption token, the default is a new create request that carries the whole conversation. The one exception is when all you're doing is adding a `user` message, which is what you tried. If that request comes back with `thread_not_found`, the exception no longer helps, and you fall back to the default.